Worried that Claude's page retrieval could leak data? Turning the Claude Platform web fetch tool off altogether is one response. To keep it and narrow it, cap the number of fetches per turn with `max_uses`, hold requests to domains known to be safe with `allowed_domains`, or use `url_sources` so that links in client-side tool results no longer qualify for fetching. The cap has an exception: resuming a turn with a resumption token, through the beta Resumable Messages feature, can take it past `max_uses`.